Priya runs IT for a logistics company whose staff use Claude Desktop through Amazon Bedrock. The company has bought Claude Enterprise, and her dispatchers worry that months of conversations, projects and skills will disappear when they change over. Priya had started drafting instructions for copying everything by hand.

Claude Desktop has a migration for this case. An organization can move the app from a cloud provider such as Amazon Bedrock to Claude Enterprise and keep each user's local chats, sessions, projects, tasks and skills. IT changes the configuration first. Each user's work then migrates when that user signs in to Claude Enterprise on the same computer, so a dispatcher should sign in on the machine that holds the earlier work. Skills need one additional step: they come over after the administrator turns on the skills settings.